One gateway bill covers three agents at a wholesale plant nursery, and the owner asks which of them accounts for most of it. All three share a self-hosted Claude Managed Agents server, so a fixed header would look identical on every call.

The file-only `inference.headers` setting solves this with values written as `{ from: <source> }`, which identify the call or its session so that usage can be metered by agent or person. These entries use header names that the nursery picked:

```yaml
x-agent: { from: agent_id }
x-session: { from: session_id }
x-env: { from: environment_id }
x-call: { from: request_id }
```

`request_id` gives the model call's ID, `session_id` the session's ID, and `environment_id` the ID of the session's environment. `agent_id` gives the ID of the session's agent, even when a subagent makes the call, so grouping by it credits delegated work to the session's agent.